**Getting an exact match after a swap reprice**

Rounding is absorbed by assigning the remainder to the final inflow in each group, so repriced inflows equal the outflows exactly. A separate rule covers the case where the inflow token amounts add up to nothing (`totalInflowTokens == 0`): the gap between outflow and inflow fiat is then split evenly across the inflows. Both rules are part of the ASC 845 repricing logic of the tres-asc845-swap-reprice-skill, a Claude Code skill in the TRES Finance plugin.